**`data` and `next_page` in a List Agents response**

`data` and `next_page` are the two top-level fields returned by List Agents (`GET /v1/agents`) in the Claude API's Managed Agents beta. `data` is an array of `BetaManagedAgentsAgent` objects, one per agent. `next_page` is an opaque cursor string pointing to the following page, and it is null once no results remain. The outline below shortens the agent object to two fields.

```json
{
  "data": [
    {"id": "agent_011CZkYpogX7uDKUyvBTophP", "type": "agent"}
  ],
  "next_page": "next_page"
}
```